`disabledBuiltinTools`, a setting for third-party (3P) deployments of Claude Desktop, became more granular in v19.9903.0 (2026-12-10). An entry for `WebSearch` or `WebFetch` could now cover only Code, or everything except Code. The change came with a warning: at least one plain entry must stay in the list, because otherwise older versions turn off every built-in tool.